**Keep downloads and uploads in separate folders for Claude's browser use tool**

Webpages can trigger downloads, so the contents of a browser's download folder are partly decided by the pages it visits. Allowing uploads from that same folder would make each of those downloaded files eligible to be sent out again. For that reason, an application running the browser use tool (`browser_toolset_20260801`) on the Claude API picks a different, dedicated location as the allowlisted upload directory when it turns on the optional `file_upload` member.